**The tolerant partial-JSON parser in the Python and TypeScript Claude SDKs**

The tolerant partial-JSON parser is what the Python and TypeScript Claude SDKs use to accumulate tool input streamed with `eager_input_streaming`, the tool flag that disables server-side buffering and validation. It is forgiving by nature: an unescaped inner quote ends a string early, and trailing garbage is dropped. Malformed input therefore often comes back as a silently truncated object with no exception raised. Always validate the parsed input against the tool's schema before running the tool.